**Q: Can a single PreModelSwitch matcher cover several models, or do I need one hook entry for each?**

A single matcher can do it. Claude Code (v2.1.251 or later) accepts three forms for a PreModelSwitch matcher, which selects the model switches your hook runs before:

* an exact name, such as `claude-opus-4-6`
* a `|`-separated list, such as `claude-opus-4-6|claude-opus-5`
* a regular expression, such as `.*opus.*`

Each form is compared against the canonical name of the model being switched to. A list suits a few specific models, and a regular expression suits a whole family. If the hook blocks switches, also check `to_model` in its input, since every PreModelSwitch hook runs when the target has no determinable canonical name.